A game developer has connected an MCP server with a long list of tools to Claude Code. He uses it only occasionally, and he would like none of its tools loaded up front, so that they are looked up only through a search.

The MCP server setting `alwaysLoad: false` does this. Claude Code 2.1.287 changed that setting so that it defers all of the server's tools behind tool search. He sets it in the config of the server in question:

```
alwaysLoad: false
```

The effect covers every tool that the server offers, not a subset, and it applies to the server whose config carries the setting. Anyone who already had `alwaysLoad: false` on a server before upgrading should expect this changed behavior from 2.1.287.